**Two kinds of "work order" and five join anchors**

"Work order" names different records in production and in maintenance, since both systems use that term. A joined plant dataset therefore has to hold them apart, and only the production kind serves as an anchor for the join. The remaining four anchors are part, sales order, lot and asset, making five in total. This design belongs to `data-consolidate`, the skill in Anthropic's Claude for Manufacturing plugin that builds one working dataset from a plant's exports and connectors.